Storage destination deletes in Enterprise Frontier Safeguards (EFS, beta) are restricted by platform. A storage destination is the entry for a customer-owned bucket on the Claude Console's Data retention page. With Claude Platform on AWS, the destination can't be deleted after any workspace has used it. With Claude Platform, a destination for an Amazon S3 bucket can be deleted on one condition: Anthropic's records must show that the organization uses Claude for internal tools alone. When the delete isn't available to you, speak with your Anthropic account team before you take away Anthropic's access to the bucket.